`max_content_tokens` on the `web_fetch_20250910` tool sets the maximum number of tokens that web page text content can use when it is included in the context of a Claude Messages API request. The field is optional, with a minimum of 1. Two caveats apply: the limit is approximate, and it has no effect on binary content such as PDFs.

```json
{
  "type": "web_fetch_20250910",
  "name": "web_fetch",
  "max_content_tokens": 50000
}
```